**Every example I see for Claude CMEK uses `us-east5`. Is that the only Cloud KMS location Anthropic accepts?**

No. A customer-managed encryption key (CMEK) for Claude can live in any Google Cloud KMS location, so `us-east5` is an example, not a requirement. The location does affect latency: `us-east5` or `us-central1` gives the lowest.

If you're creating a new key ring and have no other preference, pick one of those two. With the gcloud CLI, the location goes in the `--location` flag, and it also appears after `locations/` in the key's full resource name.